Film producers use a location-scouting app that checks permits, sunlight and parking for each candidate street. The app renders only the text blocks that `claude-opus-5-5` returns, so the screen stays blank until the shortlist arrives.

What the producers are missing is progress updates, the short notes that Claude writes between tool calls. Each one comes back as its own thinking block, and by default that block is empty. Code that shows only text blocks therefore has nothing to show.

On the Messages API, two additions put text in those blocks: `thinking.display` set to `"updates"`, and the `thinking-display-updates-2026-08-18` beta, since the setting is in beta. With the Python SDK, the scouting app adds these arguments to `client.beta.messages.create`:

```python
thinking={"type": "adaptive", "display": "updates"},
betas=["thinking-display-updates-2026-08-18"],
```

The app then also shows every thinking block that has text.